**Q: I heard Claude Code helped finish an abandoned Skyline feature in about two weeks. True?**

Yes. The feature was the Files View panel in Skyline, the MacCoss Lab's protein analysis software: a new interface showing all document-related files, with file system monitoring and drag-and-drop organization. It was a year-long project that sat unfinished after the developer who owned it left. Principal developer Brendan MacLean picked it up with Claude Code, and two weeks later it was done, with all final commits co-authored by Claude. "Prior efforts left in that shape have typically ended up being discarded," he says. Developers rotate often in an academic lab, as grad students finish degrees, postdocs move on and interns leave at the end of summer.